A business journalist writing about AI startups wants a case where better generated output was followed by higher sales. Mutiny, a North American startup whose Claude-powered agents build branded pitch decks, deal rooms and business cases, is one example. According to Anthropic's case study of Mutiny, the company's monthly recurring revenue (MRR) grew 120% week over week after its launch. The case study says product quality translated directly into this business traction. CTO Nikhil Mathew credited the model: "Opus is what allowed us to connect all of those dots." CEO Jaleh Rezaei said that putting in Opus enabled the public launch. The journalist should report the 120% figure as week-over-week growth in MRR since launch, attributed to the case study.